Giving scanning and response a map to work from is the purpose of the threat-context use case on Anthropic's cybersecurity page. As Anthropic describes it, Claude first builds a threat model out of the codebase and its earlier vulnerabilities, and next adds ATT&CK mapping, attribution and infrastructure links to raw indicators so analysts do not begin without context. Two open-source tools go with this work: the Threat Model skill and the Threat Intel Enrichment agent.